**What goes in the Agent Proxy's `secrets.yaml`?**

*I've stored my token next to the self-hosted Agent Proxy. What does the entry that describes it look like, and does it differ in Kubernetes?*

Each entry in the secrets file is keyed by its id, the name you later enter on claude.ai. The `material` field says where the value is, and `allowed_hosts` lists the hosts it may go to. On a Linux VM, the entry names the file that holds the token:

```yaml
example-api-token:
  material: file:/etc/agent-proxy/secrets/example-api-token
  allowed_hosts: [api.example.com]
```

In Kubernetes, `material` names the path where the pod mounts the Secret:

```yaml
example-api-token:
  material: file:/etc/agent-proxy-secrets/example-api-token
  allowed_hosts: [api.example.com]
```

The two example paths look alike, but the VM uses `agent-proxy/secrets` and the pod uses `agent-proxy-secrets`.